A customer support platform's manager wants a monthly report separating the Anthropic cases her team answered from those that ran out of time. The current report marks every finished case as "done".

The Safety Cases API, a beta part of the Compliance API on Claude Platform, records the distinction. A Safety Case is a case about flagged messages. Once it closes, `status.type` is `closed` and `status.reason.type` explains why:

| `status.reason.type` | Meaning |
| --- | --- |
| `responded` | Anthropic has the team's response. |
| `window_ended` | No valid response reached Anthropic within 7 calendar days of `created_at`. |
| `ended_by_anthropic` | Anthropic ended the Safety Case before that. |

The report can group closed cases by this value and count `window_ended` as the missed ones. Anthropic can add close reasons, so it also needs a group for values it doesn't recognize.